**Scheduled deployments on self-hosted Claude Managed Agents: supported? Any catches?**

They're supported, with limits beyond those on the hosted service. The extra limits fall into two groups.

The first is about what a scheduled deployment can use. A self-hosted server restricts this, so check what each deployment relies on against those restrictions before you move it.

The second is about timing. Runs can be late, and runs can be skipped. If other work depends on a scheduled run, learn when those cases occur, and don't assume that every run happens at its scheduled time.